A marketing director at a furniture maker has just received a generated set of brand guidelines. Before she hands it to her copywriters, she wants to know which parts rest on solid evidence and which are educated guesses.

Brand Voice, a Tribe AI plugin for Claude Cowork kept in the anthropics/knowledge-work-plugins repository, addresses this in its guideline-generation skill. The skill includes a confidence scoring methodology that defines how to assign and interpret a score for each section of the generated guidelines. There are three levels. High means a section is well-supported and actionable. Medium means it is reasonable but could benefit from more data or team confirmation. Low means it is a best-effort recommendation, and team review is strongly recommended. Reading the level on each section tells the director where her team's review is most needed.